The Compliance API in Claude for Government, which returns activity events, was changed in release 2026.10.14.1 to return only the most recent 30 days of activity. A request that reaches further back does not fail. It succeeds, and its response holds only the events from the last 30 days.